# Skills as prompts in the Claude Code GitHub Action

The Claude Code GitHub Action (`anthropics/claude-code-action`) runs Claude Code inside a repository's workflows. When a workflow supplies the `prompt` input, Claude starts without waiting for an `@claude` mention. That input can hold ordinary text, and it can also hold a skill invocation, written as a slash command. The setup depends on where the skill lives.

## Skills stored in the repository

A skill kept in the repository's `.claude/skills/` directory exists on the runner only after the code is checked out. Place `actions/checkout` ahead of the `anthropics/claude-code-action` step, then give `/skill-name` as the prompt:

```yaml
steps:
  - uses: actions/checkout@v6
    with:
      fetch-depth: 1
  - uses: anthropics/claude-code-action@v1
    with:
      anthropic_api_key: ${{ secrets.ANTHROPIC_API_KEY }}
      prompt: "/skill-name"
```

## Skills shipped in a plugin

A skill packaged in a plugin must be installed first, and two inputs handle that. `plugin_marketplaces` points to the marketplace, and `plugins` names the plugin to install. The prompt then uses the namespaced form `/plugin-name:skill-name`.

The value of `plugins` follows the pattern `plugin-name@marketplace-name`. The part after the `@` is the name that the marketplace declares in its own manifest. It is not taken from the repository URL, so read the manifest before writing this line.

```yaml
plugin_marketplaces: "https://github.com/anthropics/claude-plugins-official.git"
plugins: "code-review@claude-plugins-official"
prompt: "/code-review:code-review --comment ${{ github.repository }}/pull/${{ github.event.pull_request.number }}"
```

| Skill location | Preparation | Prompt form |
| - | - | - |
| `.claude/skills/` in the repository | `actions/checkout` runs first | `/skill-name` |
| A plugin | `plugin_marketplaces` and `plugins` | `/plugin-name:skill-name` |